# Troubleshooting: denied, failed, or stalled MCP calls in Claude Code

These entries cover calls from Claude Code to Model Context Protocol (MCP) servers.

## `MCP tool requires user interaction; not supported via --permission-prompt-tool`

**Cause.** The server set `_meta["anthropic/requiresUserInteraction"]` to `true` on this tool, meaning that a person must approve each call. In non-interactive mode, Claude Code turns an `allow` from the `--permission-prompt-tool` tool into a deny for such a tool, because the prompt has to reach a person.

**Resolution.** Get the prompt in front of a user. An Agent SDK application is one route: its `canUseTool` callback receives these calls and may approve them, since the application is expected to show them to a user.

## A tool prompts despite an allow rule, or is denied with no prompt

The same annotation explains both. Matching allow rules don't skip its prompt, the `acceptEdits`, `auto`, and `bypassPermissions` modes still show it on every call, and "don't ask again" isn't offered. Under `dontAsk`, or in a `-p` run with nothing to answer the prompt, the call is denied.

## `connection closed before the tool call was answered`

The connection closed while the call was pending, and Claude Code didn't repeat the call. It can repeat a pending call once, on a new connection, to an HTTP server or a claude.ai connector. The server author enables this by marking the tools that are safe to call twice.

## A cloud session is waiting and no card appears

The server may have sent an elicitation request, which asks you for input such as a value or a sign-in. Without a card at claude.ai/code or in the Desktop app's **Code** tab, you can't answer it there. Click the stop button to end the turn in your own session.